Catching a problem before it turns into a failure means linking what equipment looks like in an inspection with what its sensors and operational data report. IFS Nexus Black does this through Resolve, its AI assistant for engineers. Drawing on Claude's multimodal capabilities, the product goes through thousands of equipment images, correlates readings from sensors, and finds patterns that run across visual inspections and operational data.